Test cases for a code-review bot include a comment that is only a reviewer's tag, `@username`. The developer sends it with the `ant` CLI and tries swapping the shell's outer quotes to keep it literal, which is the wrong place to look.

In a document passed on standard input or a structured flag value such as `--message`, a leading `@` marks a file reference. To send it as text, escape it. The quotes inside the YAML or JSON decide the form, and the shell's quotes don't. With double quotes in YAML or JSON, write `"\\@username"`. In YAML with single quotes or no quotes, write `\@username`.

```bash
ant messages create \
  --model claude-opus-5-6 \
  --max-tokens 1024 \
  --message '{role: user, content: [{type: text, text: "\\@username"}]}'
```